**One Cowork task, three records: a side-by-side comparison**

Imagine the same task done in Cowork by a Claude Enterprise user: Claude reads a long text report and an image through tool calls, then writes a summary. It can be recorded in a Compliance API local session (Cowork in Claude Desktop), a Compliance API remote session (Cowork in the cloud), or OpenTelemetry logs.

**Label.** The desktop run has an ID beginning `clls_` and `product_surface` set to `cowork`. Its local siblings use `claude_code`, `claude_science`, `claude_in_chrome`, or an `office_agents` prefix. The cloud run has a `cse_` ID and `cowork_remote`; the other remote values are `claude_tag` and `claude_projects`. OpenTelemetry uses neither labeling scheme. Cowork coverage is stable in both families.

**Prompt and summary.** Both transcripts include the user's prompt and the assistant's response. In OpenTelemetry, their presence depends on the content-capture settings an admin configured.

**The long report.** File contents enter a transcript only by way of tool calls, and only as text. If the tool result has a 40,000-byte text entry, either transcript returns 10,000 bytes by default, the same cap that applies to each tool input. Up to about 1 MiB can be requested. Cowork's OpenTelemetry logs show the file path, a truncated summary of the tool input, and result metadata such as size and success. The optional, size-capped setting for capturing result and file contents belongs to Claude Code.

**The image.** The two session families differ here. The local transcript shows a placeholder where the non-text content was, and the remote transcript omits it.